**Q: Hours ago I told Claude Code "don't push." The session got long, and later it pushed in auto mode anyway. Wasn't my instruction saved somewhere?**

It wasn't saved as a rule. Auto mode's classifier, the model that reviews Claude's actions for you, re-reads stated boundaries from the conversation transcript every time it runs a check. If context compaction removes the message where you set the boundary, the boundary can be lost, which may be what happened in your long session.

To keep a restriction from disappearing this way, add a deny rule under `permissions.deny` instead of relying on the chat message. Deny rules can block push commands, matched as written, in every permission mode.